After a streamed Claude reply has been displayed, how does a Python program get the whole message as JSON? The answer depends on how the stream was started in the Anthropic Python SDK. A stream from `create(..., stream=True)` is only events, with no finished message assembled. A stream from the async `client.messages.stream(...)` helper offers `await stream.get_final_message()`, and `message.to_json()` serializes what it returns. Below, `client` is an `AsyncAnthropic` instance.

```python
async def main() -> None:
    async with client.messages.stream(
        max_tokens=1024,
        messages=[{"role": "user", "content": "Say hello there!"}],
        model="claude-opus-5-6",
    ) as stream:
        async for text in stream.text_stream:
            print(text, end="", flush=True)
        print()

        message = await stream.get_final_message()
        print(message.to_json())
```